**Backlog ticket: turn the async tools sample into our staging deployer**

**Background.** The team has run the Python client from the async tools tutorial for Claude Managed Agents (beta, header `managed-agents-2026-04-01`). Async tools let a client message an agent while a slow custom tool runs. The sample uses a `claude-opus-5-6` agent with one custom tool, `deploy`, and we want it inside our release application.

**Work item 1: supply real deployment code.** The sample deploys nothing. It calls this stand-in, which our own code must replace:

```python
def run_deploy(tool_input: dict[str, object]) -> str:
    time.sleep(2)
    if "branch" not in tool_input:
        raise ValueError("branch is required")
    return "Deployed to staging."
```

**Work item 2: handle failures.** The sample sends an error result when `run_deploy` raises an exception, but an application needs handling for other failures too. One case to cover is an event stream that ends early.

**Check before estimating.** The sample rests on three assumptions. Confirm each against our release flow and note any that fail:

1. The agent makes a single `deploy` call.
2. No budget is involved.
3. Nothing other than that call waits on the client.

The sample also skips the permission outcome of each call, so it is valid only for tools on `always_allow`. Our `deploy` tool has that setting by default if we create it through the API.

**Acceptance criteria.**

- A failed deploy still produces a `user.custom_tool_result` event with `is_error` set to `True`, because a call stays open until it has a result.
- An early end of the stream is handled.
- No check compares the agent's messages with fixed text or a fixed sequence, since both their wording and their order differ from one run to another.